**`response.content` mixes text with other blocks. How do I pick out the shell commands and pair each output with its request?**

Filter on two fields, then pair by ID. In the Claude API's Python SDK, a bash tool call is a block whose `type` is `"tool_use"` and whose `name` is `"bash"`. Run the `command` from its `input` in your own persistent shell object, `bash_session` below:

```python
tool_results = []
for content in response.content:
    if content.type == "tool_use" and content.name == "bash":
        if content.input.get("restart"):
            bash_session.restart()
            result = "Bash session restarted"
        else:
            result = bash_session.execute_command(content.input.get("command"))
        tool_results.append(
            {"type": "tool_result", "tool_use_id": content.id, "content": result}
        )
```

Every `tool_use` block gets its own `tool_result`, whose `tool_use_id` repeats the block's `id` and whose `content` holds the output. All the results go back together in the next `user` message.